**Q: My Python Agent SDK script dies on Linux with `Argument list too long` since I expanded my system prompt. Is the API rejecting it?**

The API never saw it. When `system_prompt` is a string, the Python Claude Agent SDK passes the whole prompt as one command-line argument to the CLI subprocess that it launches. A prompt longer than the OS argument-length limit makes that launch fail at process spawn, before any API request goes out, and `Argument list too long` is how Linux reports it. The fix is to move the prompt into a file and load it with `system_prompt={"type": "file", "path": "..."}`, where `path` points to that file.